Priya maintains a guard script that Claude Code runs before each tool call on her team's monorepo. Today it can do two things: exit with code 2 to stop the call, or exit quietly. She wants it to allow some calls, block others and hand the doubtful ones to the person at the keyboard.

Her script is a hook, a command that Claude Code runs automatically at a lifecycle event. Exit codes only let a hook block or stay silent. JSON output gives finer-grained control. Instead of exiting 2, the script exits 0 and prints a JSON object to stdout. Claude Code reads specific fields from that object, including decision control fields for blocking, allowing or escalating to the user. A simple example of such an object ends the turn with a message:

```json
{ "continue": false, "stopReason": "Build failed, fix errors before continuing" }
```